**Q: Our power users will pile up hundreds of conversations. I figured `list_sessions()` parses every transcript in full, or calls the API, so I was planning to avoid it on sidebar load. Am I right to worry?**

Neither assumption holds. The Claude Agent SDK's `list_sessions()`, available in Python from `claude-agent-sdk` v0.1.51, reads file stats plus the head and tail of each transcript rather than the whole file. That keeps it fast even when the project's transcript directory contains hundreds of files. It also spawns no subprocess and makes no API call, so populating a sidebar with it involves reading from disk and does not start the agent.